**Setting an announcement for an organization in Claude Desktop**

An administrator who wants an organization announcement in Claude Desktop supplies a `title`, a `body`, an `id` and a `placement` of either `inline` or `modal`. These four members sit under `appearance.announcement` in JSON configuration from a local file or bootstrap server:

```json
{
  "appearance": {
    "announcement": {
      "title": "<string>",
      "body": "<string>",
      "placement": "modal",
      "id": "<string>"
    }
  }
}
```

The matching MDM (device management) key is `organizationAnnouncement`, an `object` that shipped in v5.1231.0 on 2026-11-10. Devices need that update first: an older Linux version rejects a profile with any unknown key, an older Windows version rejects one holding only unknown keys, and Setup's settings then no longer apply either.